# The sec-default mod in Claude Code

A mod is a Claude Code plugin whose behaviour lives in a hooks module, where functions of the form `($, e, next)` hook the engine's events. The sec-default mod, published in the `mods` folder of the anthropics/claude-code GitHub repository, is the security default for organizations.

**Why it exists.** Function hooks give every plugin a say on every event, in chain order. Plugins that a person installs occupy the user tier, which lies beneath the organization's prepend tier and above its append tier. Before function hooks, a person's plugin had no reach over some of what an organization sets: its classic hooks, its managed CLAUDE.md and rules, its settings, its MCP allowlist, and the deny rules and permission prompts in force on its machines. Seated outermost, sec-default keeps exactly those away from the user tier. It also keeps a person's mod from carrying out the model's call before the permission check has allowed it. Everything else passes through untouched.

**Its three moves.** Outside a stop, the state in which a mod the organization requires has stopped running, sec-default does one of three things with an event:

1. It continues past the user tier with `next.to(e, "append")`.
2. It refuses a user-tier caller or module by name: a `deny` when `next.origin.tier` is `user`, or `{ refuse }` when a module's pinned `e.tier` is `user`.
3. It passes the event with `next(e)`.

**What it decides by.** A subject's provenance comes from the event's pinned `e.provider`. Policy comes from this call, and one read serves a burst of tool calls:

```ts
$.settings.read({ source: "policy" })
```

Both inputs fail closed, so an unreadable policy counts as a policy in force. The module itself is `hooks/register.ts`, and `hooks/policy/` reads the managed settings.